Best practice validation for AI agents built on the Atomic Agents framework is offered by a plugin in the Claude marketplace, alongside guided workflows and progressive-disclosure skills. All three features are stated in the plugin's marketplace listing as part of its development workflow. The plugin that provides them is named Atomic Agents, the same name as the framework that it supports.